# Worked Example: Configuring the Zoom Cobrowse SDK on a Support Form

Take the form from the Zoom plugin's customer support co-browsing guide (anthropics/knowledge-work-plugins). It has four inputs: name, email, SSN and account number. The guide's configuration lets a support agent highlight fields in the customer's browser, stops the customer from annotating, and hides two of the inputs from the agent.

First comes the SDK itself. A loader snippet inserts a script from `https://us01-zcb.zoom.us/static/resource/sdk/${ZOOM_SDK_KEY}/js/2.13.2`, where `ZOOM_SDK_KEY` is a constant holding the developer's SDK key, and it exposes the global `ZoomCobrowseSDK`.

Next, the markup flags the sensitive inputs with the class `pii-mask`:

```html
<form id="customer-form">
  <input name="name" placeholder="Full Name">
  <input name="email" placeholder="Email">
  <input name="ssn" class="pii-mask" placeholder="SSN">
  <input name="account" class="pii-mask" placeholder="Account Number">
</form>
```

The settings object then turns agent annotation on, turns customer annotation off, and points `piiMask` at that class:

```javascript
let sessionRef = null;

const settings = {
  allowAgentAnnotation: true,
  allowCustomerAnnotation: false,
  piiMask: {
    maskType: "custom_input",
    maskCssSelectors: ".pii-mask"
  }
};

ZoomCobrowseSDK.init(settings, function({ success, session, error }) {
  if (success) {
    sessionRef = session;
  }
});
```

Because `maskCssSelectors` is `".pii-mask"`, the selector matches the SSN and account number inputs, which are hidden from the agent. It does not match name or email.

The last call passes these settings to `ZoomCobrowseSDK.init`. Its callback is handed an object with `success`, `session` and `error`. When `success` is true, the guide keeps the `session` object, which it uses to attach event listeners and, later, to start the co-browsing session.